Rohan is due to collect his mother from the railway station and does not know whether to leave home yet. If he has the RailCore connector added to Claude, he can ask where her Indian Railways train is right now. RailCore's live positions can lag by a few minutes, and every answer says when it was last updated, so he should read that time before deciding.

RailCore handles two related questions. It can say which trains leave a station in the next few hours, and which trains run between two places on a given date. Rohan could use the second one to look at his mother's options for the day she travels back.